Once a minute is the supported pace for a job that continuously pulls an organization's Claude usage or cost data. A brief exception is fine: an export that walks through many pages of a report may send requests more quickly while it runs. When a dashboard has to update often, the recommended approach is to cache results. These recommendations apply to Claude Platform's legacy Usage and Cost API for Claude Console organizations.